**Q: Command and arguments for the professor's approval queue in legal-clinic?**

In Anthropic's Claude for Law School Clinics plugin, the skill is supervisor-review-queue, which holds student work until the professor approves it. It accepts `--approve ID`, `--return ID 'note'` or `--edit ID`, where the ID is a queue entry's identifier such as `Q-003`. With no arguments, it shows what is waiting, organized by urgency and by student:

```
/legal-clinic:supervisor-review-queue
```

To approve an item:

```
/legal-clinic:supervisor-review-queue --approve Q-003
```

To send one back to the student with a note:

```
/legal-clinic:supervisor-review-queue --return Q-004 "Check the service requirement — local rules changed"
```

These commands work only if the clinic's supervision style is "formal review queue". Under another style, the skill explains that no formal queue exists.